On macOS, Claude Code's sandbox refuses all Unix socket connections until specific paths are listed. To open a single one, such as `~/.ssh-agent.sock`, name it in settings.json:

```json
{"sandbox": {"network": {"allowUnixSockets": ["~/.ssh-agent.sock"]}}}
```

A listed socket can expose a great deal; `/var/run/docker.sock`, for instance, hands a sandboxed command control over the Docker daemon. The array of paths is the macOS-only setting `sandbox.network.allowUnixSockets`.